`@anthropic-ai/bedrock-sdk` exports the TypeScript client `AnthropicBedrock`, which calls Claude on Amazon Bedrock with a bearer token rather than AWS credentials when `apiKey` is set:

```typescript
import AnthropicBedrock from "@anthropic-ai/bedrock-sdk";

const client = new AnthropicBedrock({ apiKey: "your-bearer-token", awsRegion: "us-west-2" });
const message = await client.messages.create({
  model: "us.anthropic.claude-opus-4-6-v1",
  max_tokens: 1024,
  messages: [{ role: "user", content: "Hello!" }]
});
```

The C# counterpart sends requests with `await client.Messages.Create(new MessageCreateParams { ... })` on a client built like this:

```csharp
var client = new AnthropicBedrockClient(
    new AnthropicBedrockApiTokenCredentials
    {
        BearerToken = "your-bearer-token",
        Region = "us-west-2",
    }
);
```

Models numbered 4.6 or lower need the last major SDK version before API version `2026-10-21`.